At a logistics company, a few developers have been letting an AI agent write code for them, and the chief technology officer now wants all of engineering to work that way. He asks a staff engineer where the difficulty will lie: in the software they adopt, or somewhere else?

Fiona Fung's Code with Claude session, "Running an AI-native engineering org", takes a position on this. Its premise is that when agentic coding, meaning coding carried out with AI agents, goes from an individual tool to an org-wide default, "the tool isn't the hard part…your processes are." The claim is tied to that condition, the move from individual use to the default across an organization. Fung, who is Leader for Engineering and Product for Claude Code and Cowork, draws on Anthropic's own case, where the bottlenecks in review, ownership and hiring changed and norms were rewritten to keep shipping.